Claude for Google Workspace (beta) can still be enabled in organizations that block Google Workspace Marketplace apps, and an admin has two ways to do it. One is allowlisting: in the Google Admin console under Apps, Google Workspace Marketplace apps, Settings, set Marketplace access to "Allow users to install and run only allowlisted apps," then add Claude through Apps list, Allowlist app. Users can then install it themselves. The other is admin install from the Marketplace listing, which works even while user installs are blocked.